A developer building a recipe-planning assistant has an empty directory and Terraform on his machine. He wants Terraform to manage his Claude Platform resources, and he is searching for a plugin to download and copy into place by hand.

A manual download isn't needed. The Anthropic Terraform provider, the beta plugin that manages Claude Platform resources as code, is declared in a file called `main.tf`. A `terraform` block lists it under `required_providers` with the source address `anthropics/anthropic`:

```hcl
terraform {
  required_providers {
    anthropic = {
      source = "anthropics/anthropic"
    }
  }
}
```

He then runs one command in that directory:

```bash
terraform init
```

`terraform init` installs the provider from the Terraform Registry. The provider requires Terraform 1.11 or later and the `ant` CLI, so both belong on his machine before he continues with the recipe assistant's resources.